**The `(principal, url)` verification cache in MCP Events**

`(principal, url)` is the key under which a server caches webhook endpoint verification in the MCP Events extension (SEP-3415, created 2026-10-05). The principal is the MCP identity used for authorization, and the URL is the callback address. One successful challenge handshake, allowlist hit or match in the receiver's well-known document covers all of that principal's subscriptions to that URL, across refreshes and across different `arguments`. The cover stops at the principal: a verification earned by one principal never waives the challenge for a different one.